### One reference for how Claude model naming works

**Question.** I'm writing onboarding notes for new hires who'll be configuring Claude API calls. I'd like to link something authoritative on model identifiers, and people also keep saying "snapshot" and "alias." Is that three different docs?

**Answer.** A single link is enough. The Claude Platform page titled "Model IDs and versioning" explains how model IDs, aliases and pinned snapshots work. It's at https://platform.claude.com/docs/en/about-claude/models/model-ids-and-versions. Your notes could add that the ID for a given model can vary by platform. Claude Sonnet 5.5, for instance, is `claude-sonnet-5-5` on the Claude API, `anthropic.claude-sonnet-5-5` on Amazon Bedrock, and `global.anthropic.claude-sonnet-5-5` on Amazon Bedrock (bedrock-runtime).